The founder of a two-person startup, Leila wants better answers from her code-search product but fears any change that raises the bill each time a customer asks something.

Contextual embeddings suit that constraint. The technique adds relevant context to every chunk before embedding, so the work happens once, when documents are ingested. According to the Claude Cookbook guide "Enhancing RAG with contextual retrieval" (September 13, 2024), it carries only a one-time ingestion cost and adds no per-query costs. For the guide's dataset of 9 codebases, that cost was about $3 with prompt caching, the feature that the guide credits with making the method practical for production.

The $3 figure belongs to that dataset and assumes caching is used. On it, contextual embeddings reached 92% Pass@10, meaning the correct chunk was among the top ten results about 92% of the time. Leila would pay at ingestion and then search the enriched index.